For a look that is professional and calming, with a maritime character meant to call up the serenity of deep ocean waters, Anthropic's theme-factory skill offers a theme named Ocean Depths. That characterization comes from the theme's own Markdown file, `skills/theme-factory/themes/ocean-depths.md`, kept in the GitHub repository anthropics/skills. The repository holds Anthropic's implementation of skills for Claude, each one self-contained in its own folder, and theme-factory is among them.